**Zoom Video SDK command channel: what it is for**

The command channel is a Zoom Video SDK feature that enables custom data exchange between participants. The Windows example in the Zoom plugin, part of Anthropic's knowledge-work-plugins repository, gives four use cases for it. They are application-specific signaling, game state synchronization, custom control messages and real-time collaboration data. In each case the application defines the content of the messages that participants pass to one another.